**We're drowning in generated PRs. How did the Claude Code team split review between Claude and people?**

Fiona Fung, Director of Engineering for Claude Code and Claude Cowork, called the norm "trust but verify" at Code w/ Claude SF 2026. The team used Code Review heavily. Claude handled style and linting, pull request (PR) feedback requests, catching bugs and fixing them before a full commit, and adding tests. Humans reviewed where expertise matters. For legal review, Fung always wanted her legal partner involved in risk tolerance. For trust boundaries and security-sensitive code, she wanted the domain experts. Product managers and designers also needed to be involved, for product sense and taste.